After a gardener approves the Claude account login in a plant-watering reminder app, the developer plans to take the access token and work out from it whose plants to show.

Signing in with Claude, a Beta Service, identifies the person through the ID token, and sign-in doesn't use the access token. Whether an ID token comes back depends on `scope`, a required parameter of the authorization request that holds one or more sign-in scopes. The ID token is returned only when `openid` is among them. For the reminder app, a value that also asks for the email address looks like this:

```
openid email
```

With that `scope`, the token response contains `id_token`, the only field that identifies the person. A request that leaves out `openid` returns no `id_token` at all.